**Two teammates gave me pre-unpause advice: one says kill leftover sandboxes, the other says "touch" old sessions. Who's right for self-hosted Claude Managed Agents?**

Both are. Stop every sandbox that you suspect, because one that still runs can regain Git and gateway access. And a session past its idle limit can lose `/workspace` soon after the unpause, so reset its idle time first. As an administrator, wait for `paused`, then send updates with no changes just before unpausing. With the Python SDK:

```python
client = Anthropic()

for session in client.beta.sessions.list(
    agent_id="agent_local_011CYm1BLqPXpQRk5khsSXrs", statuses=["idle"]
):
    print(session.id, client.beta.sessions.update(session.id).updated_at)
```